Retrieving a Zoom meeting's details and listening for that meeting's events are handled by separate skills in the Zoom plugin for Claude, found under `partner-built` in the anthropics/knowledge-work-plugins repository. Fetching the details comes first and belongs to the skill named zoom-rest-api. Subscribing to and receiving meeting events comes second and belongs to the skill named webhooks. This two-skill chain, REST retrieval before event handling, is the one listed in the plugin's guide "Meeting Details with Event Subscription".